**One distributor, two workloads, two answers**

A restaurant-supply distributor uses Claude in two ways. Its sales staff analyze order data with it, and a no-cost web tool produces reorder suggestions for the restaurants that buy from the company. Restaurant managers only read the suggestions and never write a prompt. While linking AWS accounts in Anthropic's Verification Portal, the developer is asked what each account is for.

The sales analysis is **Internal use**, which covers assistants, coding help, or data analysis for you or your team. The reorder tool is **Customer use**, because people outside the business use it. Being free doesn't change that, and neither does the fact that end users can't prompt the model.

A company with both uses should keep them in separate accounts. Some access levels work only with **Internal use**, and changing an answer later takes Anthropic support.